**Uploaded my file, but how does the code execution container see it?**

I uploaded `streaming.csv` through the Anthropic Files API and have the metadata object. What do I add to the message so Claude's code can read the file?

Add a container upload block to the user message's content, next to a text block holding your request. In Python the content looks like this:

```python
[
    {
        "type": "text",
        "text": "Run a detailed analysis to determine major drivers of churn."
    },
    {"type": "container_upload", "file_id": file_metadata.id},
]
```

`file_metadata` is the object returned by the upload, and its `id` is the unique file ID. The `container_upload` block makes the file available to the code execution tool, which also has to be included in the request's `tools` list.